**Declaring icon dimensions in MCP**

For a scalable icon such as an SVG, a Model Context Protocol (MCP) server declares `["any"]`. To state one size it writes something like `["48x48"]`, and to state several it lists them, as in `["48x48", "96x96"]`. These string arrays belong in `sizes`, a field that an `Icon` object may include or omit under revision 2026-07-28 of the specification.